**Q: Which outside tools does Claude Design hook into?**

Anthropic's Claude Design product page names eight: Adobe, Canva, Gamma, Lovable, Miro, Replit, Vercel, and Wix. Claude Design connects with each of them so that designs, prototypes, and files can move between the tools a team already uses.

In practice, you build and refine a visual or a set of slides with Claude, send it on to one of these apps, and keep working there. Anthropic's Help Center has more information about the destinations you can send work to.